**Getting the same string from quoted and unquoted fields**

These three lines of a Claude Code plugin settings file mean the same thing in YAML:

```yaml
field1: value
field2: "value"
field3: 'value'
```

To make a grep-and-sed parser agree, the extracted text is piped through `sed 's/^"\(.*\)"$/\1/'`, which removes surrounding double quotes, and then through `sed "s/^'\\(.*\\)'$/\\1/"`, which removes surrounding single quotes. Handling both forms is listed as the "Quotes in Values" edge case in plugin-dev's plugin-settings parsing guide for `.claude/plugin-name.local.md` files.